Turning an existing test suite into a harness that can fairly compare old code with its port takes three stages in the Claude Code Migration Kit. The tests are first categorized, then rewritten for portability, and finally the resulting judge is validated against known answers. Claude is told to carry out this sequence using a workflow. The instructions come from `prompts/00b-judge-setup.md`, the kit's "00b — Judge setup" prompt.